**`tool.check` hooks compared with permission rules**

A `tool.check` hook in a Claude Code mod is code that runs when Claude Code decides whether a tool call may run. It suits decisions that depend on what is true at that moment, for example the current Git branch or a value that another hook recorded. It is not the tool for a fixed command or path. That case belongs to a permission rule such as `Bash(npm test)`, which needs no code at all.